# Reporting Scopes in Zoom's Classic OAuth Model

The Zoom plugin in the GitHub repository anthropics/knowledge-work-plugins is a partner-built Claude plugin for planning, building and debugging Zoom integrations. Its oauth skill bundles a reference of Zoom's classic OAuth scopes. A scope is a named permission, and each entry in the reference gives a short description, usually followed by the APIs associated with that scope.

The scope `report:read:admin` carries the description "View report data", and its APIs fall into three groups.

**Meetings.** The scope is associated with meeting reports in general and with the more specific detail, participant, poll, Q&A and survey reports for meetings. A meeting activities report belongs here as well, and so does the history meeting and webinar list, which spans both kinds of event.

**Webinars.** Five webinar APIs appear under the same scope: Get webinar detail reports, Get webinar participant reports, Get webinar poll reports, Get webinar Q&A report and Get webinar survey report.

**Usage, operations and billing.** The remaining entries are the daily usage report, active or inactive host reports, the sign-in/sign-out activity report, the operation logs report, telephone reports, the cloud recording usage report, the remote support report, upcoming events reports, billing reports and billing invoice reports.

Chat reporting is not part of that list. It has a scope of its own in the Report category, `report_chat:read:admin`, described as "View your team chat history report". Only two APIs are associated with it: Get chat message reports and Get chat sessions reports. An integration that reports on both meetings and team chat therefore finds its APIs under two different scope names.